# Briefing: What "Lay the Foundation" Asks of Life Sciences Leaders

**Subject.** Step 1 of Anthropic's Enterprise AI Transformation Guide for Life Sciences is titled "Lay the foundation." It covers three tasks: defining an AI strategy around life sciences use cases, building alignment among scientific, regulatory and technical stakeholders, and establishing governance that meets GxP (Good Practice), FDA and EU AI Act requirements.

**Both sides of the ledger.** The guide wants leaders to understand the opportunity and the challenges together. On the opportunity side it cites 20 to 30 percent gains in productivity and large reductions in documentation time. Against those it sets four challenges: upfront investment, regulatory complexity, data integration hurdles, and the need to keep scientific judgment at the center of every result.

**Whose support is needed.** Alignment, as Anthropic describes it, means securing backing from several groups, among others:

- The CEO, CFO and COO control resources and set strategic priorities.
- The CSO, VP of R&D and Head of Computational Biology understand research realities and influence scientific teams.
- The VP of Clinical Operations, Head of Regulatory Affairs and Head of Clinical Data Management own the path to submission.
- The CIO and CISO manage technical infrastructure and security.
- Compliance and quality teams ensure GxP and regulatory adherence.

**Timing of compliance work.** AI governance in life sciences has to address frameworks that other industries never encounter. For that reason the guide advises building compliance into the architecture from day one, and it warns that retrofitting compliance after deployment is costly and sometimes impossible without rebuilding.